A single `for await` loop covers a plain streamed reply, but a streamed conversation with tools needs a second level in the Claude API TypeScript SDK. The outer level yields one item per runner iteration (a message), and each item is iterated again to reach its stream events. The object read this way is the beta tool runner, built by `client.beta.messages.toolRunner` with `stream: true` and named `runner` here:

```typescript
for await (const messageStream of runner) {
  for await (const event of messageStream) {
    if (
      event.type === "content_block_delta" &&
      event.delta.type === "text_delta"
    ) {
      process.stdout.write(event.delta.text);
    }
  }
}
```